`_state.json.approve_each_round` records who gates the changes in an eval hill-climbing loop, which edits a Claude-powered app and reruns a fixed eval each round. By default the change is applied and the user reviews the result afterward. The alternative shows each round's diff for a yes/no before it runs, and is recommended for customer-facing copy, legal, medical or regulated content, or anything the user said a human must own. A state file for the default mode contains this field:

```json
"approve_each_round": false
```